**Q: How are misconceptions written up in `k12-lesson-plan-creation` math plans?**

They appear under "Vocabulary & anticipated challenges", the third part of a math lesson plan in this skill from Anthropic's k12-teacher-skills repository. The guidance calls for 2–3 misconceptions, and each one is written in the same three parts: *What students do*, *Why it happens* and *Teacher move*. A teacher reading an entry therefore sees the error itself, its cause and a response to it. The vocabulary half of that heading lists 3–5 key terms, each with a brief definition. This format holds whether or not the teacher has been identified as using the Illustrative Mathematics curriculum.